**A compaction job fires while a build is running**

Claude Mythos 5.2 has asked for a build tool, the build is still executing, and the harness's compaction routine comes due. The routine has to be postponed. The assistant turn that requested the tool must be resent with its thinking left whole, followed by the result once it arrives. For Claude API models with preserved thinking, the rule is never to compact in the middle of a tool round, meaning while a `tool_use` still awaits its `tool_result`.